**Suppose our impact assessment shows the system is high-risk under the EU AI Act. My understanding is that a different skill in the plugin tracks that afterward. Is that right?**

That's right. In the ai-governance-legal plugin of Anthropic's claude-for-legal repository, the aia-generation skill produces the AI impact assessment and then hands off to the reg-gap-analysis skill if new regulatory obligations emerged. The examples it gives are EU AI Act high-risk status and a new sector rule. The reg-gap-analysis skill, which corresponds to the plugin's regulation-to-policy gap analysis workflow, is the one that tracks the gap from there. The handoff applies only when the assessment has surfaced new obligations.